**Session recap** is the `/config` setting in Claude Code that controls automatic recaps, the one-line session summaries shown when you return to the terminal after stepping away. It is on by default for every plan and provider; open `/config` and turn it off to stop them. In non-interactive mode the automatic recap never appears. Claude Code limits automatic recaps, and the output of the on-demand `/recap` command, to 400 characters.